**Q: I'd like to get better at making sense of the answers Claude gives me, and I suspect it would help to know where they come from. Does Anthropic have something that covers both?**

The Claude Academy video "What happens when you talk to AI?" addresses both. First, it breaks down the prediction process behind every AI output, since AI models like Claude work by prediction. Second, it explains how to better interpret the responses you get back from an AI such as Claude. Along the way it looks at the moment after you send a message, when the AI appears to be "thinking," and shows what is going on under the hood. The video is 5 minutes long.